**Q: A call names a file but doesn't declare upload support. Should my TypeScript MCP tool run without the file, or fail somehow?**

Don't run it. In Anthropic's sample for Claude uploads through the experimental `io.modelcontextprotocol/files` extension (`@modelcontextprotocol/server` 2.4.0), the server throws a `ProtocolError` with code `-32021` when three things hold: the call doesn't declare `upload` as an object, the file's `size` is above 0, and the file has no `data`. Here `declared` holds the extension settings that the call declared, and an array doesn't count as an object:

```ts
const canUpload = declared.upload instanceof Object && !Array.isArray(declared.upload);
if (!canUpload && file.size > 0 && file.data === undefined) {
  throw new ProtocolError(-32021, "This app can't send files to this connector, so the tool didn't run.", {
    requiredCapabilities: { extensions: { "io.modelcontextprotocol/files": { upload: {} } } }
  });
}
```